**One of our added hosts points at the wrong tunnel ID, and everything else is correct. Should I delete the stored domain and rerun setup to be thorough?**

No, skip both. This case covers a Claude Enterprise MCP tunnel on Docker Compose, with a server certificate that setup issues, where only an added host has the wrong domain or ID. The fix stays on that host:

1. Correct `.env` there.
2. Because the ID is new, store a connect token on that host. A domain-only fix skips this step.
3. Copy the first host's certificate to that host only. The copy applies the change.

For a research preview tunnel in claude.ai, this works only on release 3.0.0 or later.